Someone designing an optional addition to the Model Context Protocol faces two version histories: that of the core protocol and that of the extension, which evolves independently. Compatibility has to be thought through and accounted for across both. This is a MUST-level requirement, not a recommendation, in SEP-2133, the Extensions proposal for MCP created on 2025-01-21. The proposal records the design as accepted when it reached Final status; the current specification and its changelog show any changes made since.